# Worked example: extracting nutrition labels whose rows vary

A grocery app reads food labels with JSON outputs, the Claude structured outputs mode in which the response follows a JSON Schema. Every label has a product name, some give a serving size, and the nutrient rows differ from product to product.

**First attempt.** The developer typed `nutrients` as a `dict` in a Pydantic model and got `{}` back. The Python SDK sends a `dict` field as an object with empty `properties`, and the TypeScript SDK treats `z.record()` the same way. The API accepts that object, but `additionalProperties` has to be `false`, so Claude is limited to listed keys, and none are listed.

**Are the keys known?** If the app needed only fat, protein and salt, a nested Pydantic model (or `z.object()` in TypeScript) naming those three would be the fix. Here the rows are unpredictable, so the field becomes an array of pairs:

```json
{
  "type": "object",
  "properties": {
    "product": { "type": "string" },
    "serving_size": { "type": ["string", "null"] },
    "nutrients": {
      "type": "array",
      "items": {
        "type": "object",
        "properties": {
          "key": { "type": "string" },
          "value": { "type": "string" }
        },
        "required": ["key", "value"],
        "additionalProperties": false
      }
    }
  },
  "required": ["product", "serving_size", "nutrients"],
  "additionalProperties": false
}
```

One row then arrives as `{"key": "fiber", "value": "3 g"}`.

**The missing serving size.** `serving_size` is required but accepts `null`. Requiring each property and permitting `null` wherever the input may have nothing is good practice on any model, because it helps avoid lost values. It carries a cost on Claude 5.5 and earlier models, where some rules and limits differ: there, properties allowing `null` count toward the limit on union types.